A pruning job for a tide-and-fishing forecast app keeps the five newest revisions of a skill, removing an old one each time a new one goes up. In the job's README, the developer guesses the access from the HTTP verbs: POST means create, DELETE means delete.

For skill versions in Claude Models on Google Cloud (Anthropic managed), that guess fails on both counts. Adding a version and removing a version are both authorized by `skills.update`:

| Route | Permission |
| --- | --- |
| `POST /v1/skills` | `skills.create` |
| `POST /v1/skills/{skill_id}/versions` | `skills.update` |
| `DELETE /v1/skills/{skill_id}/versions/{version}` | `skills.update` |
| `DELETE /v1/skills/{skill_id}` | `skills.delete` |

`skills.create` covers only a brand-new skill, and `skills.delete` covers only removing the skill as a whole. For its two changing calls, the job needs `skills.update`; an HTTP 403 on either points to that permission. `roles/claude.user` and `roles/claude.admin` include it, and `roles/claude.viewer` doesn't.